An open-source maintainer, Ilan, gets bug reports that his plugins no longer load in Claude Code. His marketplace's name resembles an official Anthropic one, and Claude Code refuses it. His draft reply tells everyone to remove the marketplace and start over.

Users don't need to do that. As the publisher, Ilan renames the marketplace in his `marketplace.json`, and users then update it instead of removing it. For anyone whose marketplace isn't declared inline in a settings file with `"source": "settings"`, keeping it means waiting for the maintainer's rename and running:

```bash
claude plugin marketplace update <name>
```

Removal would cost them more, since `claude plugin marketplace remove <name>` also uninstalls the plugins and deletes their data, options, and secrets where it can. Inline marketplaces follow a separate procedure of renaming the entry in the settings files.